Before a museum launches its chat guide for visitors, the director asks the developer a plain question: how did the maker of this model test it, and what did it decide about releasing it? The guide runs on Claude Fable 5.1, and so far the developer's only evidence is twenty tricky questions he typed in himself.

Anthropic answers that kind of question in a system card. The card for this model covers the safety evaluations and the deployment decisions for two models, Claude Fable 5.1 and Claude Mythos 5.1, and it is published at https://www.anthropic.com/claude-fable-5-1-mythos-5-1-system-card. The developer can send the director that link.

The second name may puzzle the director. Claude Mythos 5.1 offers the same capabilities as Claude Fable 5.1, but only to organizations verified through Anthropic's verification programs, and its evaluations and deployment decisions are in the same card.